A food-truck collective is choosing a model for its supplier-ordering bot, which calls the Messages API on Amazon Bedrock. The shortlist is Claude Fable 5.1, Claude Fable 5.2 and Claude Sonnet 5.6, and the bot must swap old chat for a summary at the end of each market day.

The fit is on-demand compaction (beta `compact-2026-09-04`): the bot sends the `compaction` parameter when it chooses and continues from the returned summary block. Amazon Bedrock's Messages API lists it in beta for these models:

- Claude Haiku 5.5
- Claude Sonnet 5 and 5.5
- Claude Opus 4.7, 4.8, 5 and 5.5
- Claude Fable 5 and 5.1
- Claude Mythos 5 and 5.1

From the shortlist, only Claude Fable 5.1 qualifies. Amazon Bedrock (bedrock-runtime) is a separate entry with a different model list.